A newly promoted controller at a manufacturing company has to get her team ready for the yearly check of how well their financial safeguards work. She wants help drafting test papers and deciding how serious each gap is.

The audit-support skill in the finance plugin of Anthropic's knowledge-work-plugins GitHub repository covers this work. It supports SOX 404 compliance, where management assesses internal controls over financial reporting, and it addresses control deficiency classification, remediation and testing of common control types. The plugin installs with:

```bash
claude plugin marketplace add anthropics/knowledge-work-plugins
claude plugin install finance@knowledge-work-plugins
```

The skill states its own limit: it does not provide audit or legal advice, and qualified financial professionals should review all testing workpapers and assessments. It also notes that significance and materiality are context-specific concepts that auditors ultimately assess. The controller therefore treats any output as a draft for professional review.